Rosa maintains internal tooling for a logistics company. One morning a Claude Code request fails, and she searches her configuration for a tool called "14" without finding anything:

```text
API Error: 400 ... tools.14.custom.input_schema: JSON schema is invalid
```

No tool has that name. The number after `tools.` is the failing tool's position in the tool list that Claude Code sent with the request, so it can't be looked up as a name.

The message means that one tool declared an `input_schema`, the description of the parameters it accepts, that isn't valid JSON Schema draft 2020-12. The Claude API validates these schemas and rejected the whole request because of that one tool. Rosa's next step is to find the MCP server (a server that supplies tools to Claude Code) that declares the schema, then remove, disable or fix it.